A 403 and a 400 have different causes when a Claude Console organization with Enterprise Frontier Safeguards, linked under a Claude Enterprise parent, requests chats, files, projects, users, groups, or roles from the Compliance API. Both occur while the parent's Compliance API is off. If the scopes on the key are correct, the call still fails, with the 400 error named "Compliance API not enabled". If the response is a 403, a Console Admin API key explains it, since such a key is unable to hold those endpoints' scopes.